**Managing Zoom divisions: the scope with the unusual spelling**

To create, update, get, assign or delete a division through Zoom's APIs, an app looks to the classic OAuth scope described as "View and manage divisions". Anyone searching for it in `classic-scopes.md`, the scopes reference of the Zoom plugin in `anthropics/knowledge-work-plugins`, should expect the letters of "write" to be swapped. The file prints the name with "wirte": `division:wirte:admin`.